Retail demands fast results, unlike some industries with long development cycles, and Anthropic names three pilot projects meant to deliver value quickly. One applies AI to demand forecasting and inventory optimization, another to customer service and support, and the last to content generation and marketing optimization. The three are set out as strategic pilots in Step 2, "Launch a pilot," of Anthropic's Enterprise AI Transformation Guide for Retail.